An assistant corporate secretary has spent years keeping the board's paperwork consistent. He worries that a drafting tool will impose its own layout and leave him rewriting every heading and clause.

In Anthropic's claude-for-legal repository, the corporate-legal plugin's `/written-consent` skill drafts unanimous written consents, documents by which all members of a board or committee approve an action in lieu of a meeting. Step 3 of the skill does supply a standard template, running from title and recitals through resolutions to signature blocks. The company's own style governs, however. The step tells Claude: "Use the house format. The structure below is the standard — adapt to match the precedent or seed format exactly." The precedent is the closest prior consent found in a connected consents repository; the seed format comes from sample consents when no repository is connected. The result remains a draft for attorney review.